**Q: My teammate insists Anthropic trims oversized page reads server-side, so our browser executor for Claude needs no size limit. True?**

That's mistaken. The browser use tool (`browser_toolset_20260801`) is a client toolset, meaning your application runs every call. The Claude API tells Claude about input bounds and output conventions, but it enforces none of them.

For `read_page`, which returns the page's accessibility tree as text, the convention is a ceiling of 50,000 characters. Your executor should cut the output there and state in the returned text that the cap was applied. That notice lets Claude follow up with a narrower read, either a smaller `depth` or a `ref` that limits the result to one element's subtree.